Raw Audio Capture (Linux) is an example page in the Linux Video SDK skill of the Zoom plugin for Claude, a partner-built plugin kept in Anthropic's knowledge-work-plugins repository on GitHub. Its file path is `partner-built/zoom-plugin/skills/video-sdk/linux/examples/raw-audio-capture.md`. The page names three needs that call for raw audio capture: transcription, diarization (working out which speaker is talking when), and audio analytics. It describes the pattern as one to use "when you need a minimal starting point for audio capture and downstream analysis."